**Am I right that Claude Code's OpenTelemetry data now names the third-party plugins I use, and that an environment setting removes them?**

Yes. In Claude Code 2.1.348, the OpenTelemetry data for cost, tokens and API requests was changed to name third-party plugins and their skills. The change applies when you are signed in to Claude. To keep the plugin and skill names out of that data, set:

```
OTEL_LOG_TOOL_DETAILS=0
```

The three kinds of data that Claude Code's changelog lists for this change are cost data, token data and API request data.